Before letting a data-science helper inspect CSV files with shell commands, its developer asks three things: where do the commands execute, how long may one take, and how much output goes back?

Anthropic's orchestration mode example for the Claude API, a session-level switch for parallel subagent work, offers concrete starting answers. It uses the Anthropic-defined bash tool, `bash_20250124`, and runs it locally. The Python file sets two related constants:

```python
BASH_TIMEOUT_SECONDS = 60
TOOL_RESULT_MAX_CHARS = 8000
```

These put the bash timeout at 60 seconds and the maximum tool result length at 8,000 characters. Both are constants in the example's own file rather than API parameters, so the developer can adjust them for slower analyses or longer output. Because execution is local, the CSV files need to be reachable from the environment running the script.